**Checking what a scheduled run did**

After a Claude Code Desktop scheduled task has run, you may want to look over its changes, follow what Claude did, or answer a permission prompt that is waiting. All three happen in the session that the run started. To reach it, go to the task's detail page, find the run in the **History** list, and click its row.